Grace runs overnight test migrations with Claude Code and wants Claude prompted to look in on its long-running helpers soon after they start, then less often. She wrote the timing as `10m,30m,1h` and no prompts ever came.

The format was the problem. `CLAUDE_CODE_WORKER_CHECKIN_SCHEDULE`, which needs Claude Code v2.1.283 or later and `CLAUDE_AUTO_BACKGROUND_TASKS` set to `1`, times the reminders to check on background subagents that are still running. It takes one or more comma-separated waits in whole seconds, each from `1` to `86400`, in plain digits only. Any other value or spelling reads as unset, which means no reminders.

```bash
export CLAUDE_AUTO_BACKGROUND_TASKS=1
export CLAUDE_CODE_WORKER_CHECKIN_SCHEDULE=600,1800,3600
claude
```

Each number is the wait before the next reminder. Here the first arrives after ten minutes, the second thirty minutes after that, and because the last value repeats, the rest come an hour apart.